Lukas, a developer working with a sports nutritionist, has a strong sample meal plan to include in his prompt for Claude. He also wants to say what makes the plan good, but he isn't sure where that commentary belongs so that it isn't mixed into the plan itself.

A simple pattern for adding context to a prompt example handles this. An example is a sample input/output pair that guides Claude's responses. The example output goes inside `<ideal_output>` tags, and the explanation follows the closing tag:

```
<ideal_output>
[Your example output here]
</ideal_output>

This example is well-structured, provides detailed information 
on food choices and quantities, and aligns with the athlete's 
goals and restrictions.
```

Lukas swaps the placeholder for the nutritionist's plan. The sentence after `</ideal_output>` helps Claude understand the reasoning behind a good response, not just its format.